Per-rule accuracy is reportable for Anthropic's clinical-note-extract skill because every gold field, the reference answer in its eval, carries a tag naming the trap it tests. Fifteen trap types are spread over nine adversarial cases, all synthetic. The suite for this skill of the experimental Claude for Healthcare plugin is kept under `evals/note-extract/`, and the command `bun evals/note-extract/scripts/cli.ts run` executes it.